More than 150 tools had to be searched and routed by the agent itself, with no hand-defined path for every decision. That requirement came from Pendo, whose data collection runs to billions of points a day and trillions overall. Other providers left Pendo to write the routing logic, according to Chief AI Officer Zain Lakhani. His account of the alternative was: "With Claude, we gave it 150 tools and said, 'Here's what to call when.' It handled it." He gave this as a reason for using Claude Managed Agents for Novus.